**Q: If a chat hops between Claude Opus 5.6 and another model, am I paying for reasoning that the new model can't even use?**

You aren't. The Messages API drops any thinking block, meaning a block of reasoning from an earlier turn, that the receiving model can't read, and it doesn't bill you for the dropped block. That holds in both directions: when a conversation moves to Claude Opus 5.6 and when it moves away.

So there's no need to prune those blocks yourself to save money. Keep sending the conversation's full history after the switch and let the API do the filtering. What gets dropped depends on the direction. Claude Opus 5.6 can read reasoning from Claude Opus 5.5, for example, but no other model can read Claude Opus 5.6's reasoning.